With an outline agreed, a pharmacologist is ready to write his one-page memo, yet he still cannot say in a sentence what it argues. His past memos wandered across several ideas for the same reason.

In the writing exercise of AI Fluency for Scientists (beta), a Claude Academy course, the step after choosing an outline is the thesis statement, which is the one point the memo has to make. In the same chat where he settled the outline, he asks Claude:

```
Propose a thesis statement for the memo, in one or two sentences. Don't draft anything else yet.
```

He does not have to accept the first proposal. The course has the writer tell Claude what they agree with and what they disagree with, repeating this until the thesis says what they mean. Work on paragraphs comes after that.